A schema written as a dict beginning `{"type": "json_schema", ...}` needs a new home when Claude structured-output code moves to the `anthropic` Python SDK 1.x, since `output_format` no longer takes it. Wrap the dict under a `"format"` key. If the call was already setting `effort`, the two share one dict and the existing entry is preserved. The argument that receives this dict is `output_config`.

```python
client.beta.messages.create(
    ...,
    output_config={
        "effort": ...,  # existing setting stays
        "format": {"type": "json_schema", "schema": Order.model_json_schema()},
    },
)
```